**Does a "retain nothing" coding setup cover security statuses?**

Engineers building a flight-simulator add-on work under zero data retention (ZDR) for Claude Code. One of them reasons that any security status he records in claude.ai will be discarded soon, so he keeps a duplicate in the team wiki.

His assumption is wrong. Such a status is a Security posture attestation, recording how the organization stands on a security control. Under ZDR for Claude Code, Anthropic stores both of its parts: the fields (value, dates, account) and the comment (the written answer).

Attestations are likewise stored under customer-managed encryption keys (CMEK) and on a HIPAA-ready Enterprise plan, where comments usually cannot be saved. None of the three settings shortens how long the fields or a saved comment are stored. They remain until someone clears the attestation or Anthropic deletes them with the organization.